**Two camps on my team. One wants to fix Claude Sonnet 5's shallow answers on tricky debugging with prompt wording, the other wants to change a setting. Who goes first?**

The setting goes first. When Claude Sonnet 5 under-thinks or reasons shallowly on complex problems, raise the effort parameter, which trades token spend for intelligence, to `high` or `xhigh` before trying to prompt around the problem.

Prompt wording is the secondary tool, and it fits two situations. One is wanting finer control while running hard workloads at `medium`. The other is a latency requirement that keeps you at `low`. For the latter, add targeted guidance such as:

```text
This task involves multistep reasoning. Think carefully through the problem before responding.
```